A developer at a consulting firm is planning an assistant that will work through long research assignments on its own, taking one step after another without a person directing each lookup. He wants to know whether any plugin for S&P Global data is meant for that style of work.

The Claude marketplace listing for S&P Global - Adaptive Retrieval names three uses for which it calls the solution ideal: deep research, multi-step analysis and autonomous agent workflows. The developer's project matches the third and involves the first two. "Ideal" is the listing's own judgment of the plugin.

The design that the listing describes explains the fit. Adaptive Retrieval, built by Kensho, is meant for open-ended workflows where the data path isn't predefined. Given a natural language query, the system routes across S&P Global data sources, generates the queries and assembles cited results automatically.